Marcus leads a support engineering group and has written a custom style for how Claude presents its answers. Each new hire copies the file over manually, and he would prefer to ship it with the team's Claude Code plugin, `my-plugin`.

Plugins can include output styles. Marcus saves the file as `output-styles/<name>.md` in the plugin, in the custom output style format, with `name` and `description` in its frontmatter. It appears in the `/output-style` picker alongside the user's own styles, labeled `<plugin>:<name>`. A style named `terse` in his plugin would be listed as `my-plugin:terse`.

The manifest key for this component is `outputStyles`, set in `.claude-plugin/plugin.json`. Setting that key replaces the scan of the `output-styles/` folder; it does not add to the scan.